The Claude survey card, which users see in Cowork or chat, displays the organization's name and explains that answers go to the organization's admins, not to Anthropic. Surveys are treated as the organization's data, so Anthropic accesses them only as necessary to operate the service. The feature is in beta for Enterprise plans, and organizations using customer-managed encryption keys (CMEK) can't use it during the beta.